The monday.com plugin for Claude Cowork has a listing with three example requests for creating and editing work. The first is "Create a project tracker for the product launch with groups for Planning, In Progress, Review, and Done". The second is "Add a high-priority task to the tracker, assign it to me, and move it to In Progress". The third is "Build a request form for the design team - project name, deadline, and type of asset needed".